**Scan `warn` vs `fail`: what's the difference, and when is `reason` filled in?**

In the Claude Enterprise Plugins API, `content_scan.assessment` has a value only when `status` is `completed`, and is `null` otherwise. There are four values:

- `pass` means the scan found nothing.
- `warn` means it found something that doesn't block use, or that a failed scan was allowed in claude.ai.
- `fail` means the finding blocks use.
- `unknown` means there is no verdict.

A `warn` can thus be an allowed failure, so include it in review unless you accept every such allowance. For `warn` and `fail`, `reason` names the main concern, or is `null` if the scan gave none. With an `errored` status, `reason` says why no assessment exists. In all other cases it is `null`.